**Partial automatic cleanup of fallback turns in PHP**

A PHP application gets only some help when it resends a Claude turn in which a fallback model took over. Unanswered `tool_use` blocks are dropped for it if the request streams. The remaining blocks that the C#, Go, and Java SDKs would remove ahead of the final `fallback` block, including thinking, `connector_text`, and resultless `server_tool_use`, are the developer's to omit. This is how the beta `RefusalFallbackMiddleware` behaves.